**Q: What goes in zoomus.conf, and where does it live?**

For the Zoom Video SDK on Linux, the file lives at `~/.config/zoomus.conf`. According to the Linux troubleshooting guide in the Zoom plugin, a partner-built Claude plugin in anthropics/knowledge-work-plugins, it must exist with a `[General]` section that sets `system.audio.type` to `default`:

```
[General]
system.audio.type=default
```

When the file is missing, `sdk->initialize(initParams)` returns error code 7, Invalid_Parameter. A missing `zoomus.conf` is one of three conditions that the guide lists for that error. The other two are a wrong domain, which must be `"https://zoom.us"`, and PulseAudio not running.